**Async tools in Claude Managed Agents**

Async tools are a feature of Claude Managed Agents, which is in beta under the header `managed-agents-2026-04-01`. They let the agent call its tools from scripts, so the agent carries on with other work while one call waits on you. That has a safety consequence. Suppose the agent asks a person to approve a refund. The request does not freeze the session, and if nothing else holds the refund back, the money can be paid out before the person has answered.